A physician founder with an early idea for a therapy has not yet decided how many patients to enroll or what outcome to measure. She hesitates to begin, expecting to be quizzed on all of it at once.

The Clinical Trial Initialization Skill, part of the clinical-trial-protocol skill in Anthropic's anthropics/healthcare repository, sets limits on clarifying questions. Claude is told to ask only when genuinely needed for protocol clarity and to keep to a maximum of 3-5 focused questions. The questions should clarify the what and how of the intervention, not detailed study design. Claude is also told not to ask when the answer can be reasonably inferred, or when the information will be gathered in later steps, such as specific endpoints or sample sizes.

She can start by describing the therapy itself. The skill's README lists interactive sample size calculation among its features.